**Q: Max number of charts on a Claude for Legal dashboard?**

Two. The dashboard template in Anthropic's claude-for-legal repository allows one or two charts and says "Never more than two." Its reasoning is that "A dashboard with five charts is a report, and reports are harder to read than the table." The template's guidance for choosing is to pick the chart that shows the shape of the data, from three options: a risk distribution, a category breakdown or a timeline. The limit follows from the template's overall view that a dashboard's value is speed of comprehension, not visual polish.